The first shift of each day breaks a warehouse handover assistant. Its Python helper is only `return open(path).read()`, the day's log doesn't exist yet, and the failure is left for Claude to figure out.

The helper is bundled in an Agent Skill, a Claude Platform package of `SKILL.md` instructions and optional executable scripts. Such scripts should follow "solve, don't defer": they handle error conditions themselves. This version creates a missing file with default content and falls back to a default when access is refused, printing a message in both cases:

```python
def process_file(path):
    """Process a file, creating it if it doesn't exist."""
    try:
        with open(path) as f:
            return f.read()
    except FileNotFoundError:
        # Create file with default content instead of failing
        print(f"File {path} not found, creating default")
        with open(path, "w") as f:
            f.write("")
        return ""
    except PermissionError:
        # Provide alternative instead of failing
        print(f"Cannot access {path}, using default")
        return ""
```

On the morning shift, the `FileNotFoundError` branch runs and returns `""`.